Brain / hands / session is the framing of the Claude Managed Agents architecture that the launch-your-agent skill attributes to Anthropic's engineering blog. The brain is the model plus its harness, which covers the system prompt, decision logic and tool routing. The hands are the sandboxed execution environment. The session is the persistent event log of everything that happened. The skill says its own constructs sit on top of these three parts.